When an answer depends on a few lines of a large PDF or webpage, putting the full text into the context window spends tokens on material that goes unused. Claude 4.6 and later models, along with Claude Mythos Preview, can avoid this by writing and running code over the fetched content first, so that only the relevant part enters context. Claude Platform calls this behavior dynamic filtering. Turning it on is a matter of tool version: set the web fetch `type` to `web_fetch_20260209` or anything newer, such as `web_fetch_20260318`. It is not offered on Azure-hosted Microsoft Foundry deployments.